`server-side-fallback-2026-07-01` is the beta header for server-side fallback, which lets the API try another model after a refusal. The feature is in beta on the Claude API and on Claude Models on Google Cloud (Anthropic managed). You use it by adding the `fallbacks` field to a `beta/messages/create` request that also sends this header. The header does nothing without the field: omit `fallbacks` and no other model is tried. The only trigger is a refusal from a safety classifier.